**Q: New here. If I call Claude Fable 5.2 through the Messages API and never set effort, what level do I get? I assumed `medium`.**

You get `high`. That is Claude Fable 5.2's default effort level on the Messages API. Effort is one of the Claude Platform settings that exchange cost for intelligence, and you can choose it for each request.

Your assumption would hold for some other models: `medium` is the default for Claude Opus 5.5 and for Claude Haiku 5.5. Check the default for each model before comparing costs. As one example, Anthropic's prompt cache duration tests on Claude Fable 5.2 ran at the default, so their cost figures describe `high` effort.